`cma-server-admin` and `ANTHROPIC_BASE_URL` together make up a developer's terminal setup for a self-hosted Claude Managed Agents server. The first command runs from the top of the extracted archive and logs the developer in. The second points the `ant` CLI at the same URL, in a terminal kept for this server:

```bash
./cma-server-admin login https://cma.example.com
export ANTHROPIC_BASE_URL=https://cma.example.com
```

Every new terminal needs the export again. Claude Code and `docker compose` read `ANTHROPIC_BASE_URL` too, so neither should be run in that terminal.